**How unwanted code reaches a laptop through an unnecessary install**

Malicious servers and overcollecting servers (legitimate ones that gather more than their job calls for) get onto a machine by being installed as local processes. That makes one mismatch worth noticing: software from a third party that has no reason to touch anything local, but offers no way to use it except by running it on your computer. In the Model Context Protocol (MCP) ecosystem, this appears as a server distributed only as a stdio process. The author may just have taken the easiest route, so the pattern proves nothing, but it should prompt questions before you install.